**Q: If we haven't written any custom templates yet, the Prior Authorization Review skill won't produce a notification letter at all, correct?**

That's mistaken, because the skill has a fallback. The Prior Authorization Review skill, the Claude Code skill for health insurance payers in the anthropics/healthcare repository, searches for a custom letter template during Subskill 2 (Decision & Notification). When no custom template is found, it generates the letter based on the decision type and the available data. A file whose name lacks a decision type keyword, such as `template.txt`, isn't recognized as a template, so check your file names if you expected your own template to be used.